**Refreshing retrieved articles without losing Claude's cached instructions**

A news assistant replaces its retrieved articles often, while its instructions and tools hardly ever change. For prompt caching in the Claude Messages API, the goal is that new articles invalidate neither the tools cache nor the instructions cache. The way to get this is ordering plus separation: the stable instructions sit in one text block, the knowledge base (RAG) documents follow in a second block, and both blocks belong to the `system` prompt. Each one then receives its own `"cache_control": {"type": "ephemeral"}` breakpoint.